A wedding planner with a Claude Max subscription noticed that an older model had vanished from the list of choices on his laptop. He thought the phone app, or one of the other Claude tools he used, might still offer it, and he was about to check each one.

The search would not have turned it up in those places. On Oct 29, 2026, Anthropic said it was removing Claude Haiku 4.5 from the model selector, the menu for choosing a model, in chat, Claude Cowork, and Claude Design. The removal applied to the Free, Pro, and Max plans, and Anthropic's changelog specified that it included Claude Desktop and Claude Mobile. For a Max subscriber like him, switching from the desktop app to the mobile app, or from chat to Cowork or Design, fell within the same removal.